**Q: Can I make Claude Code keep its prompt cache around longer? I'm on Bedrock and vaguely remember a Bedrock-only variable for this.**

Yes. Claude Code 2.1.108 added the `ENABLE_PROMPT_CACHING_1H` environment variable, which opts you into a 1-hour prompt cache TTL (time to live, meaning how long a cached prompt lasts). It applies on API key, Bedrock, Vertex and Foundry. The variable you remember is `ENABLE_PROMPT_CACHING_1H_BEDROCK`. It was marked deprecated in 2.1.108 but is still honored, so an existing setup that uses it keeps working. The same release added a variable for the opposite need: `FORCE_PROMPT_CACHING_5M` forces a 5-minute TTL.